**Putting a new Compose memory limit into effect safely**

Unsaved memories and active sessions are at stake when the server container of self-hosted Claude Managed Agents is replaced, so wait until sessions are idle and their sandboxes have stopped. Then open a terminal free of proxy variables and of variables beginning with `ANTHROPIC_`, `CMA_` or `SSL_CERT_`. With the memory limit already edited in `docker-compose.yml`, and with whatever `-f` options or `COMPOSE_FILE` value launched the stack, run:

```bash
docker compose up -d --force-recreate cma-server
```

The last step is to look for `healthy` in the output of `docker compose ps cma-server`.